**Questions and answers: calls, texts and bookings in Zapier for Sales**

*Which services does the plugin use for calls and texts?*

Zapier for Sales, listed on the Claude marketplace, works through Zapier with four services for calling and texting: Quo, Twilio, RingCentral and Aircall.

*Is that the same list it uses for call notes?*

The lists differ, and Aircall is the only name on both. The plugin's `call-logging` component draws notes and transcripts through Zapier from Plaud, Fathom, Fireflies.ai, Aircall and Dialpad. It then records summaries as notes or tasks in the CRM, the customer relationship management system where a team keeps its contacts and deals. The listing gives "log my calls to Salesforce" as an example of what a user would say to call for it.

*What happens when a prospect books time?*

New bookings fall to the `meeting-booked` component, which supports Calendly, Chili Piper and SavvyCal. It takes four actions through Zapier: the CRM deal is created or updated, an owner is assigned, Slack is alerted, and the rep is prepped with account context.

*Does a rep have to ask each time?*

Asking each time is one option. According to the listing, a task can be done once from a chat, or it can be set up as an automation that runs for every new lead or booked meeting. A rep could, for example, handle a single Calendly booking in a chat, or set up an automation that covers each booked meeting.